Bringing agentic AI to CoCounsel for Tax, Audit, and Accounting customers was the role that Anthropic's case study gave to a then-recent Thomson Reuters acquisition. CoCounsel is Thomson Reuters' AI platform, powered in part by Claude in Amazon Bedrock, and the acquired company expected to help drive these innovations was Materia AI.